Diego wants Claude to process each new request that lands in his bike shop chain's helpdesk. His first idea is a script that asks the helpdesk every minute whether anything has arrived, and a colleague says the helpdesk should notify them instead.

These are the two integration approaches contrasted in the evaluation set of the Claude Cookbook guide "Retrieval augmented generation" (July 2, 2024). Diego's script is pull-based: it is easier to implement, but it is inefficient because it makes unnecessary calls. The colleague's proposal is push-based and uses webhooks, where the other system calls an endpoint when something happens. Push is more scalable, but it has security implications because it exposes a public endpoint.

If getting started quickly matters most, Diego keeps polling and accepts the wasted calls. If volume must grow, he moves to webhooks and plans for the security of the exposed endpoint.